People, users and teams each get a pair of tools in one Claude marketplace listing: `search_people` with `get_person`, `search_users` with `get_user`, and `list_teams` with `get_team`. A fourth pair, `search_documents` and `get_document`, handles documents. These eight tools belong to Metal, which lets a user search their firm's records from Claude.